Rules summaries for a board-game fan wiki live in a working directory, and a helper agent should consult them and the web without ever altering them. All agents in a Claude Managed Agents multiagent session (beta) share the container and filesystem, so the helper can reach the lead's files.

The "Web researcher" worker pattern makes the helper read-only through its tool configuration. Its `agent_toolset_20260401` is disabled by default, and exactly five tools are turned on: `read`, `glob` and `grep` for files, plus `web_fetch` and `web_search` for the web. In the Python SDK:

```python
worker = client.beta.agents.create(
    name="Web researcher",
    description="Fast, low-cost, read-only researcher. Give it one well-scoped question.",
    model="claude-haiku-5-5",
    system="Answer exactly the question you are given.",
    tools=[{
        "type": "agent_toolset_20260401",
        "default_config": {"enabled": False, "permission_policy": {"type": "auto"}},
        "configs": [{"name": n, "enabled": True}
                    for n in ("read", "glob", "grep", "web_fetch", "web_search")],
    }],
)
```

Every tool outside that list stays off for this worker.